**Showing Claude recent commits or conventions after compaction**

To remind Claude of recent commits once Claude Code has compacted (summarized) a full conversation, run a command that prints them, for example `git log --oneline -5`. A static message works too, such as `echo 'Reminder: use Bun, not npm. Run bun test before committing. Current sprint: auth refactor.'`. Either command goes in the `command` field of a hook in the project's `.claude/settings.json`:

```json
{
  "hooks": {
    "SessionStart": [
      {
        "matcher": "compact",
        "hooks": [
          { "type": "command", "command": "git log --oneline -5" }
        ]
      }
    ]
  }
}
```

The event name in that file is `SessionStart`, and `compact` is the matcher that ties it to compaction.